What triggers a plugin command differs from what triggers a plugin agent in Claude Code. Typing a slash command is the user's action that leads Claude Code to find the matching command and run it. Agent selection instead begins with an incoming task, after which Claude Code weighs agent capabilities and picks one. Both flows are described as part of the activation phase in `component-patterns.md`, a reference belonging to the plugin-structure skill of Anthropic's plugin-dev plugin.